**Unreadable thinking blocks are dropped, not rejected**

When a Claude API request includes a `thinking` block that the serving model cannot read, the API omits the block and completes the request. Replaying Claude Fable 5.1 reasoning to Claude Fable 5 is an example: the reasoning goes unused for that call, but no failure occurs. A developer cannot configure this case to produce an error, as of 2026-09-03. The test responsible compares the current model with the block's producer and has no error setting; it is called the model check.